A moderation API, used as an Advanced Safeguard in a Claude API deployment, checks end-user prompts to ensure they are not harmful. Anthropic's suggestion has two specifics. The check covers all end-user prompts, and it runs before the prompts are sent to Claude. It is one of two measures in the Advanced tier, alongside using Claude for content moderation.